**We're locked into a budget model for execution. Any cost-effective way to involve a top-tier Claude model?**

Possibly, and this is one of the documented exceptions to the usual advice against multi-model designs in a cost-reduction search. When the executor, the model that carries out the task, is constrained to be cheap or non-Claude, one up-front plan call by the strong model can pay off. The shape is narrow: the strong model writes a plan once at the start and has zero interaction with the executor mid-run. A design with check-ins during the run is outside that shape. The exception earns the design a task-shape preflight, not automatic adoption, and the candidate still has to beat the model×effort frontier, meaning what a single model gives you when you adjust its effort level.